Short on time, a regulatory affairs specialist wonders whether a draft protocol can cover side effects in a brief summary and leave the finer points for later. The clinical-trial-protocol skill in Anthropic's life-sciences repository does not allow that shortcut. In Section 8.3, Adverse Events and Serious Adverse Events, its instruction to Claude reads: "CRITICAL: Generate ALL subsections 8.3.1-8.3.9 with complete regulatory definitions." The section has a target of 300 lines. It begins with 8.3.1, which defines adverse events, and 8.3.2, which defines serious adverse events. Subsection 8.3.3 classifies events by severity, relationship to the study intervention and expectedness. When reviewing the output, the specialist can check that all nine subsections, 8.3.1 through 8.3.9, are present and that each regulatory definition is written in full.